# Code review: a React MCP App that connects but shows nothing

**Context.** This component is an MCP App, an interface shown with a tool call in Claude Desktop. The author reports that the tool call appears in the chat and the app does not.

```javascript
import { useApp } from "@modelcontextprotocol/ext-apps/react";

function SalesWidget() {
  const { app } = useApp({
    appInfo: { name: "My App", version: "1.0.0" },
    capabilities: {},
    onAppCreated: (app) => {
      app.ontoolresult = (result) => {
        // Handle tool results
      };
    }
  });

  return <div />;
}
```

**Connection: approved.** Every MCP App must open communication with Claude Desktop, through `app.connect()` in vanilla JavaScript or `useApp()` in React. Handlers like `app.ontoolresult` and `app.ontoolinput` stay silent until the app is connected. Here the hook connects automatically, and the result handler is assigned in `onAppCreated`, which is where React handlers belong.

**Height: change requested.** The component returns an empty `div`. Claude shows an MCP App only when its iframe has a non-zero height, and a container with no content yet is one way to end up at zero. Give the root element explicit dimensions or content that makes it tall enough to see:

```javascript
  return <div style={{ height: 320 }}>Loading sales data</div>;
```

**One more check.** Please search the rest of the project for `sendSizeChanged`. A call of the form `sendSizeChanged({ width, height: 0 })` is the other known route to a zero-height iframe.